A drone-mapping startup carefully stores its signed daily summaries but discards the access records themselves after each check. Months later, its developer wonders how she would notice if one from the spring now read differently.

Exported events from the Activity Feed deserve storage next to the checkpoints (signed summaries) of the Access Transparency transparency log, a beta feature of Claude Platform. They serve two purposes.

First, they are valid input to `axt-verify events FILE`, which proves at any later date that those copies are still committed under the log's current checkpoint.

Second, they are the baseline. `events FILE` never re-reads the Activity Feed, and `axt-verify run` re-reads only the last 7 days unless `--overlap` changes the duration. Detecting an older event removed or rewritten on the feed means re-exporting that range and comparing it with the kept copies.